Farah, an analyst who writes her own tooling, has Claude run calculations on sales data. Her script reads the printed output of every run and crashes whenever that output is missing. The cause lies in the shape of the `code_execution_tool_result` block in the beta Claude Messages API, which carries the outcome of a code execution tool call. The block requires `content` and `tool_use_id`, accepts an optional `cache_control`, and allows three kinds of `content`: a `code_execution_result`, an `encrypted_code_execution_result`, or a `code_execution_tool_result_error`. Only the first has a `stdout` field.

The error form has an `error_code` of `invalid_tool_input`, `unavailable`, `too_many_requests` or `execution_time_exceeded`. Farah's script should branch on the inner `type` before reading anything else.

```json
{
  "type": "code_execution_tool_result",
  "tool_use_id": "srvtoolu_abc123",
  "content": {
    "type": "code_execution_tool_result_error",
    "error_code": "execution_time_exceeded"
  }
}
```